**Giving a Managed Agents session access to a private MCP server**

To let an agent in Claude Managed Agents use a private Model Context Protocol (MCP) server, point it at a research-preview MCP tunnel in the Claude Console. Start a session at `platform.claude.com/sessions` and choose **Create new agent**, which makes the server list editable. Click **MCP server** under **MCP servers**; the dropdown places tunnels ahead of the public connector catalog if they belong to the session's workspace and have one or more active certificates. Pick one, fill in the **Path** the server expects and the **Subdomain** your proxy routes to it, and check the URL under **Resolves to**.